**`user.interrupt` on the event stream: what follows**

The `user.interrupt` event that you send to a Claude Managed Agents session (beta) shows up on the session's event stream after the agent applies it. The interrupted turn then ends with a `session.status_idle` event. Next, the agent begins a new turn using the `user.message` that you sent after the interrupt. One exception affects the idle event: a running workflow run can keep the session `running`, so that event might not arrive.